**Checking which browser versions can handle Zoom HD features**

Version 79 or later is the minimum for both Edge and Firefox, while Chrome needs 68+ and Opera needs 73+. Safari needs 15.2+ on macOS and iOS 15.2+, with the caution that it requires newer versions and may have limitations. These are the minimum versions for SharedArrayBuffer support, a requirement for sending 720p video in Zoom Web SDKs, as listed by the HD Video Resolution guide in the partner-built Zoom plugin of Anthropic's knowledge-work-plugins repository.